# Worked example: a week off, covered by Claude Tag

You run your work from a Slack channel that holds only you and Claude Tag (Claude in Slack). Next week you are away, and your teammate Marta is covering. The channel can answer for you if you leave one handoff message, pin it, and tell Claude both to answer from it and to pause the channel's standing work, meaning its scheduled posts.

A handoff message has four jobs. It names who is covering, gives the state of each piece of work, says what to point people at, and marks what holds until you return. This message does all four and then instructs Claude:

```text
@Claude I'm out next week and Marta is covering. Where things stand: the billing migration is waiting on legal, the dashboard rebuild is paused until the design review closes, and the onboarding runbook is pinned in this channel. Leave the pricing config alone until I'm back. While I'm out, when anyone asks here, answer from this message and the channel's history. Pause this channel's scheduled posts until I say I'm back.
```

Marta is the cover, the migration and rebuild carry their status, the runbook is the pointer, and the pricing config is the hold. Post it and pin it before you leave.

On your first morning back, send:

```text
@Claude I'm back. Turn this channel's scheduled posts back on, and post one list of what needs me first, in priority order, built from what happened here while I was away.
```

Claude replies with a single list covering everything that happened in this channel during your absence, with the items that need your attention soonest at the top.